# Decision guide: a workload authorization grant or a stored user token?

An agent in Claude Managed Agents that calls an OAuth-protected MCP server can authenticate as itself or as a user. Workload authorization grants (WAG), a beta feature on the Claude API that is available by request, cover the first case. Work through these questions to choose.

**Does the agent act for one specific user?** If it does, as when it reads that person's email, store the user's token in a vault, the Managed Agents container for credentials. If it serves no single user, use WAG. An agent that triages every new support ticket is the typical case.

**What does WAG change?** The agent accesses the server under its own identity instead of yours. You never create, store, or rotate a token or secret. The design follows the Workload Authorization Grant draft specification (`draft-carleton-workload-authz-grant`).

**Can your setup use it?** Four conditions must hold:

- Your organization has been given access to the beta.
- The MCP server supports WAG, which you confirm in the server's documentation.
- An agent declares that MCP server.
- You have permission to create vaults and credentials in the workspace where the agents run.

**How is data retained?** WAG belongs to Managed Agents, which isn't eligible for zero data retention (ZDR). The one exception is self-hosted Managed Agents under Legacy ZDR. Sessions are stateful resources, and their transcripts remain until you delete them.

| Agent's job | Acts for | Choice |
|---|---|---|
| Triage all new support tickets | No single user | `wag` credential in a vault |
| Read one person's email | That user | The user's token in a vault |